**Can I limit Claude's SharePoint search to two or three sites?**

Site-specific search restriction isn't supported. The Microsoft 365 connector for Claude, used with work and school accounts, searches SharePoint across the entire tenant. What bounds the results is the user: the search runs with that person's permissions, so Claude finds only content they're already allowed to view in Microsoft 365.

Three read permissions cover OneDrive and SharePoint. `Files.Read` reads the user's files, `Files.Read.All` reads all files the user can access, and `Sites.Read.All` reads items in SharePoint sites.